During a planning meeting, a student teacher asks her mentor how much to tell third graders about an article before they read it, and whether one reading is enough. The ELA guidance in Anthropic's `k12-lesson-plan-creation` skill, one of the agent skills included with Claude for Teachers, covers both questions in the first two phases of its typical arc for grades 3–5.

The Launch is kept small: it activates prior knowledge with one focused prompt and lets students "grapple with the text fresh." Close Reading follows, using the anchor text, the text the lesson is built around, at grade-level complexity with no leveling. Students read it twice. The first read is for gist, and the second comes with an assigned annotation purpose, so the mentor's class would know what they are marking before they reread.